A theme park operator runs a ride-queue assistant and a dining assistant in separate Claude Platform workspaces. An engineer wants records of Anthropic staff views saved in one folder per project, and some records refuse to sort.

Each Access Transparency event, an `anthropic_access` activity on the Compliance API Activity Feed, states ownership in four fields:

- `organization_id`: the owning organization, in tagged format (`org_...`)
- `organization_uuid`: the same organization, in UUID format
- `workspace_id`: the owning workspace, as a string or null
- `workspace_uuid`: the workspace in UUID format, present only when the access was scoped to a workspace

The two workspace fields go empty in different ways: `workspace_id` can be null, while `workspace_uuid` is simply absent. The engineer files by workspace when a value exists and falls back to a folder named after `organization_id` when it doesn't.